Two kinds of content share a customer-held bucket, and the customer's team can read only one. Open to them are Safety Cases and Transcripts, the readable copies of prompts and responses, where some of the platform's prompt and instruction text appears. Closed to them is the encrypted store of the prompts and instructions that the platform, the business serving them with Claude, put in their traffic. Enterprise Frontier Safeguards (EFS) names that store Sealed Safety Data.